**When the WorktreeCreate event runs**

`WorktreeCreate` is the Claude Code hook event that runs when Claude Code creates a worktree, an isolated working copy. Cases that trigger it include these:

* A session starts with `claude --worktree`.
* Claude creates a worktree mid-session and switches into it with the `EnterWorktree` tool.
* A subagent uses `isolation: "worktree"`.
* A workflow runs an agent in its own worktree.
* Claude Code isolates a background session in its own worktree.
* `claude remote-control` in `worktree` mode starts a session in its own worktree.